Intuit QuickBooks, the Claude marketplace plugin for QuickBooks Online bookkeeping, can create and send invoices, estimates and payment links. It can also record bills, expenses and payments. Its listing attaches a condition to these actions: they happen "always with a preview and your confirmation first", so the user sees each one and confirms it before it goes ahead.